Why might Claude's call go without a credential that the Claude Tag API accepted? It may not be HTTPS on port 443, which is required whatever the HTTP method. It may be a request that domain entries don't cover, such as one from Claude's fetch tool or one to GitHub in an Anthropic-hosted environment; the API accepts those hosts, yet credentials never apply. Or it may match only one of two lists that must both match. In this beta API for Claude Enterprise organizations, those lists are `allowed_hosts` and `path_prefixes`.